**Q: Am I right that renewal-tracker counts simply letting a contract auto-renew as a legal step, even though nobody sends anything?**

Yes. The renewal-tracker skill, part of the commercial-legal plugin in Anthropic's claude-for-legal repository, draws a line between tracking and acting. Tracking a renewal date is research. Acting on that date is a consequential legal step, and the skill names three such actions: sending a notice of non-renewal, letting an auto-renewal fire, and countersigning a renewal form. Letting the renewal run is on that list alongside the two active steps. The skill's reasoning is that whichever way you go, you are either committing to another term or terminating the relationship.